A commercial lawyer tries a general chatbot for a confidentiality agreement and gets back something bland that she would not send under her name. Anthropic's case study on Wordsmith, a legal technology company, describes the same complaint. It says legal documents require precise formatting, specific language and contextual understanding, and that existing solutions produced "homogenized" documents that looked AI-generated rather than professionally crafted. Wordsmith CEO Ross McNairn drew the line using an NDA, a non-disclosure agreement: "If it's spitting out a really average homogenized NDA, it's not that helpful." He continued: "But if you're getting something that structurally understands the blueprint of what a good legal document looks like, that brings you into a whole different league of usefulness."